**Tracing why a Claude Code agent was deleted**

A Claude Code agent can disappear without anyone deleting it directly, as a side effect of an attempt to delete the dedicated agent of its Slack workspace. That attempt can remove the dependent agent and then still fail on the workspace agent itself, so the parent's removal needs its own evidence: another event carrying the parent's ID in `agent_id`. In the Compliance API feed (`GET /v1/compliance/activities`), the parent's ID appears on the `ccr_agent_deleted` event in `cascaded_from_agent_id`, and the absence of a value there marks a direct deletion.